**What fields go inside `requirement_cited` in the claude-for-manufacturing sample NCR?**

Five: `source`, `document`, `locator`, `characteristic` and `stated_value`. In the sample nonconformance report (NCR) given in the NCR contract of the claude-for-manufacturing plugin (GitHub repository anthropics/claude-plugins-official), they together point to the exact place in a customer drawing where the violated requirement is stated. The values are made-up sample data:

```yaml
requirement_cited:
  source: "customer drawing"
  document: "4471-B-drawing.pdf"
  locator: "p2, datum B, 4x mounting holes"
  characteristic: "true position"
  stated_value: "0.002 in max"
requirement_not_locatable: false
```

Beside the object sits the flag `requirement_not_locatable`, which is `false` in the sample because the requirement was found and cited. The contract allows `requirement_cited` to be null only together with that flag.